**Where Claude Code precompute compaction is available**

Precompute compaction, the Claude Code feature that summarizes a conversation in the background before the context fills up, has plan, session and connectivity conditions. The plans are Pro, Max, Ultra, and Team. The sessions are interactive terminal sessions, background sessions, and the desktop app's local, SSH, and WSL sessions. It also requires feature-flag fetching, meaning Claude Code must be able to fetch feature flags from Anthropic.